**Q: On my Mac, Claude Code gives `EPERM` when I start it in a project under `~/Documents`. I figured `sudo` gets past anything, but even `sudo ls` fails there. Is Claude Code broken?**

Probably not. On macOS, `EPERM` for a working directory in `~/Desktop`, `~/Documents`, `~/Downloads` or iCloud Drive usually means macOS is blocking your terminal app from that folder. The block isn't specific to Claude Code: other commands that read the folder fail the same way. That explains your test, since `ls` in a blocked folder reports `Operation not permitted` even with `sudo`. What needs restoring is the terminal app's access, either by quitting it with Cmd+Q and reopening it or by turning the folder on under System Settings > Privacy & Security > Files and Folders.